**I worry a persistence prompt will stop Claude Fable 5.2 from ever asking me anything. I still want questions when a decision is mine.**

You will still get them, though less often. Anthropic's "Finishing work" system prompt text for Claude Fable 5.2 welcomes status notes and clarifying questions on open decisions. What changes is the waiting: the model is told to carry on with work that doesn't depend on your answer. One line reads:

```text
If you notice yourself inviting the user to redirect you or offering to wait, instead proceed on the next part of the task.
```

The text closes by saying it "does not override the need for confirmation on risky or destructive actions." Keep your own confirmation step for risky or irreversible actions as well.